# Troubleshooting: a read-only MCP tool prompts on one server and not on another

**Applies to:** the Claude tab of Claude Desktop on 3P, version 20.3155.0 or later.

**Symptom.** Linear's read-only tools run without a prompt when the `managedMcpServers` entry points at `https://mcp.linear.app/mcp`, but they prompt after you route the entry through your own gateway.

**Cause.** Claude skips the prompt in tasks, chats, and scheduled tasks only when three things hold: the tool has no `toolPolicy` entry, its server marks it as read-only, and Claude Desktop recognizes the server. Remote servers are recognized by the exact `url` in their entry. With a gateway in front of the service, or another path on the same host, read-only tools follow the same approval rules as that server's other tools.

**Check whether the server qualifies:**

- Microsoft 365: the local connector and the remote connector at `microsoft365.mcp.claude.com`
- Google's own servers for Gmail, Calendar, Docs, Drive, Sheets, and Slides
- servers run by Asana, Atlassian, Box, Canva, Figma, HubSpot, Intercom, Linear, monday.com, Notion, and Slack themselves
- Descript's and Granola's servers, for only some of their read-only tools

**Opposite symptom.** A Microsoft 365 server that you host stopped prompting for searches. That server is the exception to URL matching. From 20.12914.0, a remote server at any address qualifies if its entry's `transport` is `http` and its `name` is `Microsoft 365`, `microsoft-365`, `microsoft_365`, or `m365`, in any letter case. Up to 23 read-only tools from Anthropic's Microsoft 365 server are covered when they have no policy entry, among them `outlook_email_search`, `sharepoint_search`, `chat_message_search`, and `read_resource`. Check which account the server uses, because with one account for everyone, Claude can read whatever that account can read.